Each likely cause of an unfinished Helm rollout for a Claude Enterprise MCP tunnel goes with a status on the new pod. Cluster room for the added pod is what to check under `Pending`. The tunnel client's connection and the tunnel's capacity both need checking when the pod is `Running` but not Ready. A missing server certificate Secret or key, fixed by running setup again or re-creating `tunnel-tls`, goes with `Init:0/1`. Whether `tunnel.connectTokenSecret` names a Secret holding a `connect-token` key is the question behind `CreateContainerConfigError`. Research preview tunnels are included only from release 3.0.0.